**`ant auth login`: browser sign-in shared by SDK and CLI**

`ant auth login` launches your browser so you can sign in from `ant`, Anthropic's CLI.

```bash
ant auth login
```

Once the sign-in is complete, two tools draw on the resulting credentials automatically: the Claude SDK and the `ant` CLI itself. There is one exception. If `ANTHROPIC_API_KEY` is set in the environment, the sign-in credentials are not used automatically.